**I cloned anthropics/anthropic-cli hoping to tweak the web session viewer's UI. The viewer's source code should be somewhere in that repo, right?**

No, it isn't there. The browser viewer that the `ant` CLI (the official CLI for the Claude Platform) serves for `ant beta:sessions connect --web` is the file `viewer.html.gz`, a prebuilt build of the Console session viewer. The repository vendors it, meaning it keeps a finished copy, as an opaque artifact, and the viewer's source is not part of anthropics/anthropic-cli.

The file is kept gzipped in `internal/sessions/web/viewer/` and gets embedded into the `ant` binary exactly as stored. Changing which viewer ships means replacing that file with a gzipped newer build.